**Proving your organization role to the MCP Registry**

Publishing under an organization's name on the official MCP (Model Context Protocol) Registry, which is in preview, depends on the registry being able to confirm that the publisher is an Owner. The plain interactive `mcp-publisher login github` flow cannot currently supply that proof. Two routes can. One is logging in with `mcp-publisher login github --token <YOUR_TOKEN>`, where the value is a Personal Access Token with permission to read the organization role. The other is OIDC-based publishing from GitHub Actions.